# Checklist: what to do before your Claude Pro, Max, or Ultra plan ends

Several things become unreachable or uncertain once a paid Claude plan is over. Work through this list while the plan is still active.

**☐ Cancel with at least a day to spare.** Submit the cancellation 24 hours or more before your next billing date. That margin is how you avoid a charge for the following billing period.

**☐ Spend any unused limit resets.** Use them before the plan ends, because Anthropic can't promise they'll still be available should you resubscribe.

**☐ Decide about your linked banks.** This item applies if you use Personal Finance in Claude. After your paid plan ends you can't open Personal Finance, but the end of the plan doesn't unlink anything: your banks stay linked until you unlink them. If you don't expect to return, unlink them before the plan's last day.

**☐ Decide about your Claude Duet data.** Claude Duet also can't be opened once the paid plan has ended, and its scheduled tasks are put on hold. Anthropic keeps your Claude Duet data so that you'll find it again if you resubscribe. If you'd rather it not be kept, delete it before the plan ends.

Personal Finance and Claude Duet share a pattern: access closes with the plan, while what you set up inside them persists. For both, the cleanup belongs before the end date.